For a regional water utility's work-order system, a Java team is assembling agent requests as nested maps of strings. Typos in the keys slip through code review, and the team would prefer proper objects.

The Anthropic Java SDK supplies them. Its beta support for Claude Managed Agents, the Claude Platform feature with agents, sessions and environments, includes classes and builders whose names begin with `BetaManagedAgents` (the `BetaManagedAgents*` family). A builder is a helper object that assembles a value step by step, so it can replace the hand-made maps.

Agents are reached by chaining two method calls, each with parentheses:

```java
client.beta().agents()
```

The team can confirm each class, builder and method signature in the `anthropic-sdk-java` repository, at `https://github.com/anthropics/anthropic-sdk-java`.